`GET /v1/compliance/activities`, the Activity Feed of the Claude Compliance API, is where to point a Console Admin API key when the request really should cover the Activity Feed only. Its `activity_types[]` filter accepts activity-type strings such as `claude_chat_created`. User data, such as chats and files, needs a different credential: a Compliance Access Key created in claude.ai with `read:compliance_user_data` selected.